File transfer status in the Zoom Video SDK for Linux is a `const FileTransferStatus&`, paired with an `IZoomVideoSDKSendFile*` in `onSendFileStatus` or an `IZoomVideoSDKReceiveFile*` in `onReceiveFileStatus`. Failed canvas subscriptions go to `onVideoCanvasSubscribeFail` and `onShareCanvasSubscribeFail`, each with a `ZoomVideoSDKSubscribeFailReason`, the user and a `void* handle`. Annotation events use `onAnnotationHelperCleanUp`, `onAnnotationPrivilegeChange` and `onAnnotationHelperActived`, while alpha mode is a boolean in `onVideoAlphaChannelStatusChanged`. The Zoom plugin's Linux API reference in anthropics/knowledge-work-plugins declares these eight in `IZoomVideoSDKDelegate`, the SDK's callback interface.

```cpp
virtual void onVideoAlphaChannelStatusChanged(bool isAlphaModeOn) = 0;
virtual void onReceiveFileStatus(IZoomVideoSDKReceiveFile* file,
                                const FileTransferStatus& status) = 0;
```